# Architecture decision record: giving an engineering bot access to Jira

**Context.** The bot needs tools from a Jira Model Context Protocol (MCP) server. The team has no MCP client and prefers not to write one.

**Decision.** Call `claude-opus-5-6` through the Messages API with the MCP connector, a beta feature that connects to remote MCP servers directly and removes the need for a client.

**Constraints accepted.**

- The server has to be publicly exposed through HTTP. The STDIO server that one engineer runs locally cannot be connected directly.
- Only tool calls are supported at present. Any design that depends on another part of the MCP specification falls outside what the connector covers.

**Tool exposure.** The connector offers three approaches: enable all tools, allowlist specific ones, or denylist unwanted ones. It also permits custom settings on individual tools. The team picks an allowlist, because the bot uses only a few of the server's tools.

**Expected behavior.** Users do not have to say "Jira." With the server attached, `claude-opus-5-6` can call a tool for the implicit "what's blocking the release?" as well as for the explicit "search Jira for open bugs." If calls come too often or too rarely, the team will revise the system prompt, which steers how readily tools are called.

**Alternative considered.** Managed Agents handles MCP differently. Servers are declared on the agent rather than sent as `mcp_servers` plus an `mcp_toolset` with each request. Credentials come from a vault that each session references, so secrets never sit in the agent definition. The bot already builds Messages API requests, so the team stays with per-request configuration.